Aisha, an operations analyst at an insurance firm, reads her Claude Enterprise tenant's access groups batch by batch. Her script guesses that it is finished whenever a batch looks short, and she does not trust that guess.

The response of the Claude API's List RBAC Groups endpoint already carries the signals she needs. This endpoint, `GET /v1/organizations/rbac_groups`, is a beta organization endpoint for Claude Enterprise organizations only. The boolean `has_more` indicates whether more results remain in the requested page direction. The field `next_page`, which is a string or null, holds the token she passes as the `page` query parameter in the following request.

Her loop continues while `has_more` is `true` and stops when it is `false`. Checking `next_page` alone is not a safe stopping test, because a response can look like this:

```json
"has_more": false,
"next_page": "eyJjdXJzb3IiOiAicmJhY19ncm91cF8wMSJ9"
```